**`attestations` in `mcp_tool_policy_updated`**

`attestations` is an optional array of objects on the `mcp_tool_policy_updated` activity, returned by the Claude API's Compliance endpoint `GET /v1/compliance/activities` when an MCP tool's permission restriction was set or cleared. It lists the legal attestations given with that change, with "safe_for_phi" as one example. The array is empty when the request carried none. An MCP server that already carries an attestation is not asked again.